**Starting a fresh project on the Claude API. A blog post I bookmarked says unbuffered tool input needs a beta header. Should I copy that?**

Use the per-tool field instead. The header you read about is `fine-grained-tool-streaming-2025-05-14`, and the `eager_input_streaming` field replaces it. Set the field to `true` on each user-defined tool whose input should stream as Claude generates it, and enable streaming on the request.

The header also has a hard conflict that could affect you later. It cannot be combined with a computer use or browser use toolset entry, and the API rejects any request that sends both. The remedy in that situation is to remove the header and put `eager_input_streaming` on the user-defined tools that need it. Remember that input streamed this way is unvalidated and may be partial or invalid JSON.